**Continue with SSO** is the button that starts sign-in to the console on a self-hosted Claude Managed Agents server. Open the address that your applications call in a browser: for applications calling `https://cma.example.com`, that is `https://cma.example.com/`. Click the button and sign in through your identity provider. The server API key is not accepted by the console.